The study-plan skill in the law-student plugin of Anthropic's claude-for-legal repository lists replacing a prep course schedule among the things it does not do. For a student on a commercial prep course, the skill says that its plan can supplement the course. It warns against running two full curricula against each other and tells the student to use one of them as primary.